**I use `@` for file paths in Claude Code all the time. A colleague claims it can also point at my other running sessions. True?**

It's true, under certain conditions. Typing `@` triggers file path autocomplete, as you know. In sessions that have cross-session messaging, Claude Code also suggests your other live sessions on the same machine once you type at least one letter after the `@`. Pick one from the suggestions, and you can tell Claude to message that session.

If no sessions show up, check these points: you need Claude Code v2.1.232 or later, the session must have cross-session messaging, a bare `@` isn't enough, and only live sessions on this machine are suggested.